**A valid token that allows less than expected**

Kwame tests an operations assistant. When he approved a tool server himself, every action worked. After the company switched to granting access through its corporate login, one action fails with a permissions error and the assistant crashes.

A narrower token is something the Model Context Protocol (MCP) Enterprise-Managed Authorization extension tells clients to expect. Under this extension the organization's identity provider (IdP) decides which MCP servers employees can access and under what conditions. Tokens issued by enterprise IdPs may have scope restrictions that differ from standard MCP authorization, where each user authorizes each server independently. A scope is the range of access that a token permits.

The crash is the bug to report. An MCP client supporting the extension must respect token scopes and handle scope errors gracefully, so the assistant's developers cannot assume the scopes they saw under standard MCP authorization.